**Sending one call without the API key, four languages**

*Polyglot shop. What's the per-request syntax for leaving the key off in the Anthropic SDKs for Claude API version `2026-10-21`?*

Remove `Authorization`. The key is sent there now, so removing `X-Api-Key` leaves it on the request.

- **Python:** `extra_headers={"Authorization": omit}`
- **Go:** `option.WithHeaderDel("Authorization")`
- **PHP:** `'extraHeaders' => ['Authorization' => null]`, or remove the header in a middleware when it applies to the whole client
- **Ruby:** `extra_headers: {"authorization" => nil}`

One caution applies to all four. An authentication token uses the same header, so removing `Authorization` drops a token as well. Use this for a request that should carry no credential, not for one that should carry only a token.